Hidden thinking still draws on Claude Sonnet 5.5's output allowance, whether or not its content comes back in the response. A coding agent on this model should therefore be given the largest allowance available, 128,000 tokens, with the response streamed. The Messages API field that holds this number is `max_tokens`. SDK spelling varies by language: C# and Go code writes `MaxTokens`, and Java and PHP code writes `maxTokens`.